Developers using an SDK client for Claude Platform on AWS never decide whether to send a security token, because the client works that out from where the credentials came from. With cURL the decision is manual. Long-term IAM user credentials go without it, and temporary ones (IAM roles, SSO, STS) require the `x-amz-security-token` header. Either way the signing value is `aws:amz:<region>:aws-external-anthropic`, passed to `--aws-sigv4`.